**My boss keeps asking whether Meta or Google is doing better than it did last period. Can the Windsor.ai plugin for Claude put the platforms side by side?**

Use the `/compare-channels` command in Windsor.ai for Paid Media, the Claude marketplace plugin made by Windsor.ai.

```
/compare-channels
```

It compares four measures by ad platform: spend, conversions, cost per conversion and ROAS (return on ad spend). Each is set out for the current period against the previous one. The result therefore lets you see both how Meta Ads and Google Ads differ from each other and how each has moved since the prior period.